**`managed-settings.json` in Claude Code**

`managed-settings.json` is a system-level Claude Code file that carries enterprise-enforced settings. Its location varies by operating system. A user's own settings files, such as `~/.claude/settings.json` or `.claude/settings.local.json`, can't override what it sets, and neither can values passed with the `--settings` flag. Narrow exceptions to that rule exist, so the enforcement is not absolute.